**The one-time credit for Claude Code cloud sessions**

Claude Code cloud sessions, which run on Anthropic-managed cloud infrastructure, reached general availability with a one-time credit attached. Anthropic offered it to existing Pro and Max subscribers, at $100 on Pro and $250 on Max. The credit is for cloud sessions and is separate from usage limits. Anthropic noted in its changelog announcement that terms apply.